**Recovering when an MCP skill's files have changed**

If a server alters a skill so that its manifest of files no longer matches the one a Model Context Protocol (MCP) host retained, two steps restore access: fetching a refreshed entry with `skills/get` and securing any required approval a second time. Content that fails verification is neither loaded nor used. The same outcome follows a denied approval or a failed lookup under the Skills extension, `io.modelcontextprotocol/skills`.